**Q:** What directories does srt always guard, and what happens in a git worktree, where `.git` isn't even a folder?

**A:** Under its always-blocked directories, Anthropic Sandbox Runtime (srt) stops writes to the IDE directories `.vscode/` and `.idea/`, the Claude config directories `.claude/commands/` and `.claude/agents/`, and git's `.git/hooks/` and `.git/config`. The block applies automatically, even within a path you allowed for writing. When the working directory is a worktree or a submodule, its `.git` is a file rather than a directory. On Linux, srt blocks that file: a sandboxed command can read it but cannot change, move or remove it.